On a game studio's tools team, Rafael has now explained on five separate pull requests that their asset scripts skip a certain validation step on purpose. Claude raises the same point each time, and he keeps a saved paragraph to paste in response.

Pasted replies deal with one thread at a time. Code Review, the managed service in which Claude reviews GitHub pull requests, has a remedy for recurring feedback: the `REVIEW.md` file. When the same kind of finding keeps coming back, Rafael should ask a maintainer to add a rule about it to `REVIEW.md`. His request can describe the pattern and link the five pull requests, so the maintainer knows what the rule has to cover. Replies remain the right tool for a one-off disagreement with a single finding.